**New to this, sorry. If my service account is a workspace user and I send an update giving it the developer role, does it end up with both roles?**

It ends up with just the developer role. On the Claude API's Update Service Account Workspace Member endpoint, the request body contains `workspace_role`, of type `NoBillingWorkspaceRole`, which names the service account's new role in that workspace. That value replaces whatever role it held before. For your case, the body is:

```json
{
  "workspace_role": "workspace_developer"
}
```

After the call, `workspace_user` is gone and `workspace_developer` takes its place. Send it to `POST /v1/organizations/workspaces/{workspace_id}/service_accounts/{service_account_id}` with an `org:admin` OAuth access token; an Admin API key won't be accepted.